Tomas, a consultant, built a set of image-editing instructions for Claude on behalf of a photographer. An hour after trying it, she writes back with requests for changes, and he wonders whether this means the work went wrong.

The skill-creator guide, a reference file in the skill-development skill of the plugin-dev plugin (`anthropics/claude-plugins-official`), treats such requests as part of its skill creation process. A skill is a self-contained package that extends Claude with specialized knowledge, workflows and tools. Step 6 of the process, which follows packaging in Step 5, is called "Iterate". The guide says that after testing a skill, users may request improvements, and that this often happens right after they use it, when they have fresh context of how the skill performed. Tomas can take her feedback into SKILL.md or the bundled resources and test again.